**Spotting closed built-in and MCP calls in an event handler**

An event handler for a Claude Managed Agents (beta) session with async tools may need to notice when the server has closed a script's call. The server closes a call by writing an error result for it, so result events are the place to look: `agent.mcp_tool_result` when the call went to an MCP tool, and `agent.tool_result` when it went to a built-in tool. On such a result, the closing has put `true` in the `is_error` field. Go and C# code reads that field as `IsError`, while PHP and Java code reads it as `isError`.